**128 bits of entropy for MCP identifiers without auth**

At least 128 bits of entropy from a cryptographically secure random source, no predictable inputs, and a limited lifetime: this is standard practice for unguessable capability tokens like "anyone with the link" share URLs or password-reset tokens. UUIDv4 meets the bar, as do 22+ characters of URL-safe base64. The tradeoff is that whoever gets hold of the token has access until it expires. SEP-2567 (created 2026-03-11) applies this practice to state handles on unauthenticated Model Context Protocol servers, where a handle is a bearer token.